A business school lecturer plans to hand students a company summary and reuse it next term. He has seen handouts whose columns count backward from an unstated current year, and he asks how this one will label periods and show a decline.

The tear-sheet skill in the S&P Global plugin, published in Anthropic's anthropics/financial-services GitHub repository, labels fiscal years with actual years, such as FY2022, FY2023 and FY2024. It never uses relative labels like FY-2 or FY-1, so each column names its own year whenever students read it.

Two further number rules apply. Negative values appear in parentheses, and percentages carry one decimal place. A drop of 2.3 percent is therefore printed as (2.3%), with no minus sign. The lecturer can tell the class that parentheses in these tear sheets mark a negative number.